**Limiting hooks through Claude Code managed settings**

The hook limit is a plugin control in Claude Code managed settings. Hooks run as shell commands at points in Claude Code's lifecycle, such as before or after a tool call, and plugins can carry them. With the limit in place, the permitted hooks are those from two origins: managed settings themselves, and plugins that the administrator has force-enabled for the organization.